`Not sent — there was no way to deliver this notification` is a Claude Code message that comes from a subagent, a separate agent working apart from your main conversation. It reports that the subagent's notification didn't go out because no delivery route existed. To recover, ask Claude to send the notification from the main conversation.